**Q: Our team usually starts with a written creative brief and then spends days bouncing between steps. Am I right that fal Agent is meant to take a brief all the way to finished work?**

Yes, that matches how fal describes the product. fal Agent, the Claude-powered creative agent built on fal's generative media platform, is said to help teams turn briefs into finished content. The interaction happens in natural language. Getting from brief to result takes more than one step, so the agent orchestrates multi-step workflows, coordinating a sequence of operations that generate, edit, and refine creative assets. fal's wording in its Claude Marketplace listing is that the agent "helps teams" do this work.